**Q: I tried copying a pretty big file from S3 into my agent's sandbox and got `s3_copy_error`. The object definitely exists. What went wrong? This is Claude Managed Agents on Amazon Bedrock.**

Size is a possible cause. In this beta API, `s3_copy_error` is the general error for a copy that failed when no more specific error type describes why, and an object that exceeds the `s3_object` size limits is one such cause. A missing object is reported as `s3_not_found_error` instead. Read the `message` field of the error, found inside the `session.error` event, for a description of your case. Until the sandbox starts successfully, no tool runs in it.